A game studio keeps two Claude organizations, one for tools and one for live titles. Its quest-writing agent runs under the tools organization, and a script in the agent's locked-down sandbox sends Messages API requests with the live-titles key. Everything passes today, and the lead wonders whether any work is needed.

Work is needed, and it has a date. In Claude Managed Agents (beta), the Claude API restricts some calls from cloud sandboxes with `limited` networking. Before December 14, 2026, it still accepts many of them, including a Messages API call made with a key from a company's second Claude organization, which is the studio's exact case.

Today's success therefore says little about what happens later. The studio should move the script's call out of the sandbox before December 14, 2026. Once the restriction applies, that call fails with a 403 error.